**Keeping new data in your own storage while you migrate**

An administrator replacing an Amazon S3 bucket might clear the old selection from a workspace, intending to pick the new bucket afterward. That sequence has a cost in Enterprise Frontier Safeguards (EFS, beta): with the old bucket taken off first, fresh Sealed Safety Data can land in Anthropic-managed storage. The way around it is to make the change as a single replacement in the Claude Console, choosing the new bucket under **Sealed Safety Data storage** while the old one is still in place.